Anthropic's API and the Workbench are two developer tools listed on Anthropic's AI agents solutions page. According to that page, the API is for building agents and workflows, and the Workbench is where prompts are tested and refined. Anthropic says that developers who integrate Claude's capabilities into their apps can deliver production-grade agents faster.